A novelist is writing a thriller in a Claude project, where the chats are full of invented characters, fake street names, and a narrator with strong opinions. He also uses Claude outside of projects for recipes and travel ideas. He wants the fiction and the everyday chats kept apart, and he has been opening each session with a reminder to ignore the other side.

One setting replaces the reminders. Claude normally uses a project's memory together with memory from chats outside of projects, and with memory turned on it can reference what was saved in the project in those outside chats too. For full separation, he opens the project's page, finds **Memory**, and turns off "Use account memory."